**Including a binary file in a skill published by Terraform**

An image or other binary file can be part of a skill as long as Terraform reads it from disk. With the Anthropic Terraform provider, give the disk location in `source` and the file's location within the skill in `path`. Text that you would rather write in the configuration goes in `content` instead. Setting exactly one of those two arguments is required for every `file` block. These blocks belong to `anthropic_skill`, which publishes the whole folder as a skill.

```hcl
file {
  path   = "chart-style/sample.png"
  source = "files/sample.png"
}
```